The help desk at a university's administrative office gets five tickets in one morning with the same complaint: staff installed the work version of Claude on their iPhones, logged in with Microsoft, and were thrown back out immediately. Devin, the device administrator, had announced the app early and planned to configure its protection rules later that week.

The order matters for Claude for Intune, the managed version of Claude for iOS for Enterprise plan organizations. The app signs employees out right away if no Intune app-protection policy applies to them.

Devin needs an app-protection policy, made in the Microsoft Intune admin center, that meets two conditions: it includes Claude for Intune, and it is assigned to everyone who will use the app. The policy should exist before anyone signs in. A person left out of the assignment has no policy applying to them and is signed out.